**Choosing a `--format` in the Anthropic CLI (`ant`)**

The global `--format` flag of `ant`, the command-line tool for the Claude API, has seven values: `auto`, `json`, `jsonl`, `yaml`, `pretty`, `raw` and `explore`. The default is `auto`, which prints indented JSON. The right choice depends on who reads the output.

*A script reads a list or a stream.* Use `jsonl`. Avoid `yaml` here, since the YAML form of lists and streams changes in `ant` 2.17.0 and becomes one YAML list.

*You want to browse interactively.* Use `explore`, the interactive TUI (terminal user interface). It also opens by itself: at a terminal with no `--format`, list and retrieve commands launch it, and `stream` did so too before 2.17.0.

*You want a filtered or capped list at a terminal.* Pass `--format json`. On lists and streams, `explore` disregards `--transform`, `-r` and `--max-items`, so those flags do nothing if the TUI opens.

```sh
ant models list --max-items 5 --format json
```

*You want to watch a live `stream` command.* Pass `--format yaml` and leave `-r` off, and the events show as they arrive.

*You want to query a whole page of a list.* Use `raw`. The `--transform` flag takes a GJSON path, an expression that selects fields from JSON. On a list endpoint it normally runs against each item in turn, but with `--format raw` it runs against the entire page.